**Zoom `meeting.*` webhook events**

The `meeting.*` events are the Zoom webhook event types that concern meetings, and the partner-built Zoom plugin's webhook server example lists seven common ones. `meeting.created` signals a new meeting, `meeting.updated` means meeting details changed, and `meeting.deleted` reports a deletion. `meeting.started` and `meeting.ended` mark when a meeting begins and ends. `meeting.participant_joined` fires when a participant joins, and `meeting.participant_left` fires when a participant leaves.